Scope and permission granularity, a topic of the Model Context Protocol (MCP) Authorization Interest Group, asks whether and how MCP servers should advertise fine-grained scopes, such as per-tool or per-resource ones. It also asks how clients should request those scopes and present them. The topic extends to authorization granularity beyond scope strings, including Rich Authorization Requests, structured denials, and remediation hints.